`model: "claude-fable-5"`, passed to the token counting API, was the way given at the June 9, 2026 launch of Claude Fable 5 to measure a prompt under that model's tokenizer.

```
model: "claude-fable-5"
```

The tokenizer in question is the one introduced with Claude Opus 4.7. Measuring mattered because the same text produced roughly 30% more tokens than on models before Claude Opus 4.7, with the exact increase depending on content and workload shape.